Claude Slides is the tool used in the QBR deck example on Anthropic's Artifacts page. In it, a user connects Salesforce and asks for their readout. The resulting deck leads with the number against target, followed by top wins, top risks, and next quarter's plan, and it is ready to edit. The sample prompt asks for 10 slides for regional leadership, with one chart per slide.